File access alone is enough to run the core features of the litigation-legal plugin in anthropics/claude-for-legal, so its connectors are optional additions. For eDiscovery it can use Everlaw, Relativity, DISCO or Aurora, and for legal research CourtListener, Descrybe or Trellis. Documents can come from iManage (the DMS, or document management system) or from Google Drive, SharePoint and Box. Ironclad covers CLM (contract lifecycle management), TopCounsel supplies outside-counsel recommendations, and Gmail and scheduled-tasks complete the set. This list appears in the "What's connected?" step of the `/cold-start-interview` skill.